Chat titles alone were not enough for a construction firm's project-history tool. Its developer had the list of employees' claude.ai chats and planned one lookup for each chat's owner and a second for the conversation.

One request covers both. In the Compliance API, which opens Claude Enterprise chat content to reviewers, the Get chat messages endpoint returns the chat's metadata together with its messages:

```bash
curl --fail-with-body -sS \
  "https://api.anthropic.com/v1/compliance/apps/chats/claude_chat_01H5CWunD7RpVJ5bHa8RCkja/messages" \
  -H "x-api-key: $ANTHROPIC_COMPLIANCE_ACCESS_KEY" \
  -H "anthropic-version: 2026-10-21"
```

Top-level fields include `id`, `name`, `created_at`, `updated_at`, `deleted_at`, `href`, `model`, `organization_uuid`, `project_id`, `user` and `tags`. The conversation sits beside them in `chat_messages`, an array sorted by `created_at`.

The call works only for Claude Enterprise organizations and needs a Compliance Access Key (`sk-ant-api01-...`, created in claude.ai) with the `read:compliance_user_data` scope. An Admin API key (`sk-ant-admin01-...`) gets 403 Forbidden.